At an online retailer, Claude's calls to a shipping service fail in the support team's Slack channel, although the channel has both a rule permitting the host and a stored credential for it. Someone had also attached an older set of rules to the same channel, and that set forbids the host.

Claude Tag, whose API is a beta for Claude Enterprise organizations, keeps such rules in Bundles as allow entries and block entries. In an Anthropic-hosted environment, Agent Proxy stops at the first precedence level (channel, workspace, Slack defaults, then wider) where an entry or credential matches. Within that level a matching block entry wins: the request is refused even though an allow entry or credential matches too.

The request passes when the level's only matches are allow entries or credentials. The retailer's fix is to remove or narrow the channel-level block entry so that it no longer matches.